The Anthropic Computer Use Demo README suggests keeping a human involved in certain computer use decisions. A person should be asked to confirm decisions that may result in meaningful real-world consequences, along with any tasks requiring affirmative consent. Its examples of such tasks are accepting cookies, executing financial transactions and agreeing to terms of service. The README further asks developers to inform end users of relevant risks and obtain their consent before enabling computer use in their own products.